**Assessing exfiltration routes after a prompt injection**

To judge what a prompt injection could leak from a self-hosted Claude Managed Agents (beta) sandbox, pair what the agent can read with what the sandbox can reach, since the agent can send the first to any address in the second. Shrinking the reachable hosts helps without finishing the job. DNS lookups can carry data out even under the stricter egress mode of the `cma-sandboxes` Helm chart, `fqdnGke`, which exists for GKE with Dataplane V2.